**Since I switched `ant` profiles, `terraform destroy` dies on `anthropic_service_account`. Did someone already delete it, and should I drop it from state?**

Leave the state alone. On the Claude API, a login or federation profile without the `org:admin` scope can't see service account or federation resources. When a plan, apply or destroy reaches them, the beta Anthropic provider stops with an error and keeps them in state. That error doesn't mean they're gone, so `terraform state rm` is the wrong fix.

Give the provider block that manages those resources a credential with `org:admin` and plan again. Any resources that really were deleted show up in that plan as proposed creations.